**Q: I measured `.claude/hillclimb/<flow>/` to decide whether to commit my eval's transcripts. One number, done. Anything I'm missing?**

Two things. First, that directory needs counting twice, once with `traces/` (the transcripts) and once without, in both files and bytes. The gap between the two results is what the transcripts would cost your repo. Second, the runner and input files count as well, and they may sit somewhere else in your project, so a measurement of that one folder can come up short.

`/claude-api build-eval` does this counting before it asks how to commit. It quotes real figures on each option: "N files, ~X MB" for the eval alone and "M files, ~Y MB" for the eval with transcripts. Compare those two.